**Blank keys in the events table**

A pharmacy stock-forecasting team copies each agent session's history into a database, using the event ID as primary key. Occasionally an insert fails on an empty key, always near a moment when someone halted the agent.

In the current Claude Managed Agents implementation, interrupt events may have empty IDs. Code that stores or debugs `user.interrupt` events cannot count on the `id` field. For troubleshooting, use the event's `processed_at` timestamp along with the IDs of the surrounding events; the table can record those and use its own key. One kind of interrupt will be missing from the copy altogether. An interrupt sent while the session is paused at its budget cap is never persisted, so it does not appear in `GET /v1/sessions/{id}/events` and there is nothing to locate.